**Troubleshooting: the channel is set up, but is Claude on there?**

*Applies to:* the Claude Tag API, in beta for Claude Enterprise organizations, called here through the Python SDK. Claude Tag is Claude replying in Slack threads when it is mentioned.

*Symptom.* You called `client.beta.organization.claude_tag.slack_channels.create(...)`, received a `slack_channel` object, and cannot tell whether Claude will answer in that channel. The response includes this:

```json
"settings": {
  "enabled": null,
  "instructions": "Answer in the language of the question.",
  "model": null,
  "environment_id": null,
  "guest_policy": null,
  "reply_mode": null
}
```

*Check whether Claude is in the channel.* Setup does two things: it gives the channel an ID in the API, and it stores the channel's settings. Adding Claude to the channel in Slack is not part of it, so a successful response says nothing about membership.

*Do not read `null` as off.* The `settings` object shows only values that the channel itself stores, and inherited values are absent from it. An `enabled` value of `null` means that the channel inherits whether Claude is on. To get the answer, read what applies in the channel.

*Follow the chain of levels.* A channel inherits from its Slack workspace, and the workspace inherits from the organization's Slack defaults in claude.ai. An inherited on or off state comes from higher in that chain.

*Remember that rules differ by setting.* A workspace that keeps Claude off does not prevent one of its channels from turning Claude on. Instructions behave differently: the channel's instructions are added to those of its workspace.